Thirty days versus two days: that contrast separates two items that both block a deal from closing. A consent needing 30 days to obtain sits on the critical path, whereas a good-standing certificate available in 2 days does not. Anthropic's claude-for-legal repository uses this pair to show that blocking items are unequal. The example appears in the critical path analysis of the corporate-legal plugin's closing-checklist skill.